The Fastly Agent Toolkit, Fastly's plugin in the Claude plugin marketplace, contains six skills for a coding agent. One covers knowledge of the Fastly platform, and a second covers operations with the Fastly CLI (command-line interface). The remaining four are each devoted to a tool used in Fastly development: Falco, Viceroy, Fastlike and XVCL.